# Walkthrough: comparing a draft chart with the published one (Claude API, C#)

An analyst has a new chart saved on disk as `chart.png` and last quarter's version online. She wants `claude-opus-5-6` to look at both in a single request. One content list can hold several `ImageBlockParam` entries, and they need not share a source type, so the local file goes in as base64 while the online one goes in as a URL.

```csharp
using System;
using System.Collections.Generic;
using System.IO;
using System.Linq;
using Anthropic;
using Anthropic.Models.Messages;

AnthropicClient client = new();

string imageData = Convert.ToBase64String(File.ReadAllBytes("chart.png"));

var response = await client.Messages.Create(new MessageCreateParams
{
    Model = "claude-opus-5-6",
    MaxTokens = 1024,
    Messages =
    [
        new UserMessageParam
        {
            Content = new List<ContentBlockParam>
            {
                new ImageBlockParam { Source = new Base64ImageSource { Data = imageData, MediaType = MediaType.ImagePng } },
                new ImageBlockParam { Source = new UrlImageSource { Url = "https://example.com/chart.jpg" } },
                new TextBlockParam { Text = "How do these two charts differ?" },
            },
        },
    ],
});

foreach (var text in response.Content.Select(b => b.Value).OfType<TextBlock>())
{
    Console.WriteLine(text.Text);
}
```

The draft takes two steps to prepare. `File.ReadAllBytes` loads the PNG, and `Convert.ToBase64String` turns those bytes into the string assigned to `Data`. `MediaType.ImagePng` labels the format. The published chart needs just its address in `Url`.

After the two images comes the `TextBlockParam` with the question. The whole message is sent by awaiting `client.Messages.Create` on an `AnthropicClient`, with the model and a `MaxTokens` of 1024 set in `MessageCreateParams`.

The reply arrives as a list of blocks in `response.Content`. The final loop unwraps each block through `.Value`, keeps those of type `TextBlock`, and prints `.Text`. An equivalent loop walks `response.Content` directly and calls `block.TryPickText(out var text)`, moving on whenever the call returns false because the block is something other than text.